Some remote MCP servers authenticate with a single key rather than individual sign-ins. For a custom connector in Claude, that one key can be entered while adding the connector, kept by Claude as the connector's credential, and used by every person who uses the connector. The setting that does this is **API key**. If your version of the **Add custom connector** dialog has no such choice, the alternative is to pick **No sign-in** and supply the key in **Request headers**.